Per-message effort does not judge difficulty itself. On the Claude API it raises effort, the number of tokens the model spends, only for the user turns that need it, and something has to identify those turns. Where the application already knows the task type, that is the signal to use. Where it doesn't, a classifier makes the call. The classifier has costs of its own: the time spent waiting for it and the turns it labels wrongly both count in the result.